A developer is writing a one-page summary for teammates before they build a museum ticketing agent. The agent should rethink its plan after each availability check, and the summary has two blanks left: which models can do this, and how the feature stands on data handling.

The feature is interleaved thinking, Claude's reasoning between tool calls. It covers select models, either as available or in beta. On the Claude API, for instance, Claude Sonnet 5.6 has it as available. Claude Opus 4.5 and Claude Haiku 4.5 have it in beta, only with the deprecated extended thinking.

For the second blank, interleaved thinking is eligible for zero data retention, with restrictions that apply to Covered Models. It is also eligible for HIPAA readiness. The applicable endpoint for this eligibility is `/v1/messages`.